# Voice mode in Claude: an overview

Voice mode is the feature of the Claude apps that turns a chat into a spoken conversation. In an ordinary chat a person types a prompt and reads the written answer. With voice mode the person says the prompt aloud and hears Claude's reply spoken back, and a whole conversation can run that way. The feature suits moments when someone's hands are occupied but their mind is free.

**Availability.** Voice mode is in beta. Every plan includes it: Free, Pro, Max, Team, and Enterprise. It runs in Claude Mobile on iOS and Android, in Claude Desktop, and on the web. Of these, the phone is where it is built to work best.

**Text and voice together.** Speaking and typing are not separate kinds of conversation. A user can move seamlessly from text to voice and back again inside a single conversation, without starting a new chat for the other format.

**Search and connected tools.** A spoken conversation is not cut off from outside information. While talking with the user, Claude can run web searches and can work with the tools the user has connected. Gmail, Google Calendar, Google Docs, and Slack are examples of such tools.

**Languages.** Voice mode supports conversation with Claude in many languages.

Together these properties mean that a person on any plan can begin a chat by typing, continue it aloud, and ask Claude by voice to search the web or check a connected calendar.